A freelance developer is writing a setup script for a client. The script has to make a new resource on the Claude platform and then print everything of that kind that exists, so the client can see the result.

The resource is a tunnel, and the Tunnels API handles both steps on the same path, `/v1/tunnels`. The HTTP method decides the operation. Create Tunnel uses POST:

```
POST /v1/tunnels
anthropic-beta: mcp-tunnels-2026-06-22
```

List Tunnels uses GET:

```
GET /v1/tunnels
anthropic-beta: mcp-tunnels-2026-06-22
```

Both calls require the `anthropic-beta: mcp-tunnels-2026-06-22` header shown above, because the Tunnels API is in research preview. The freelancer should tell the client that a research-preview API like this one may change without a deprecation period, since the script will keep running after the contract ends.